Imagine a company that runs Claude Code through more than one deployment and wants a single total. Only the portion on the Claude API is tracked by the Claude Code Analytics API, and usage on any other deployment is missing from its results. Totals computed from that API should be read as Claude API figures. For Claude Platform on AWS, the place to see Claude Code usage is the Claude Console's **Usage** page.